While tidying a search script, a platform engineer finds a setting whose effect she never sees. Her test server returns the same results with or without it, and she is about to delete the line before pointing the script at the company's real Glean instance.

The setting is `requestOptions.facetBucketSize`, and it should stay. A facet is a field such as `datasource` that search results can be filtered on, and this integer is the maximum number of facet buckets to return. The API reference for the enterprise-search skill, in Anthropic's anthropics/claude-tag-plugins repository, says real Glean requires it on `POST /rest/api/v1/search`. Its advice is to always include it, because it is harmless on backends that ignore facets.

```json
{
  "query": "vacation policy",
  "requestOptions": {"facetBucketSize": 10}
}
```

With that line kept, this part of the request suits both real Glean and her test server.